On `coordinator`-type agents in Claude Managed Agents (beta), the advisor (a model consulted mid-turn) is an entry in the `agents` list of the `multiagent` block. Removing it means resending that block, still with the older `coordinator` type, minus the advisor entry. When the advisor was the only entry, `"multiagent": null` does the job. A `multiagent_20261001` block with the advisor disabled is the wrong tool here: changing the type replaces the whole block, so the `agents` list is dropped, and `subagents` and `workflows` take their defaults, which are on.